Of the two computer use identifiers, `computer_toolset_20260801` is the one to declare for Claude Fable 5.2. The other, `computer_20251124`, is a tool type that Claude Fable 5 accepts when its beta header is sent. A `tools` entry of that older type gets a 400 error from Claude Fable 5.2 on every platform except Amazon Bedrock, so migrating code should switch its declaration to the toolset.